# The Claude Tag Slack workspace resource in the Anthropic Terraform provider

The Anthropic Terraform provider, installed from the source address `anthropics/anthropic` and in public beta, manages an Anthropic organization as code. One of its resources, `anthropic_beta_claude_tag_slack_workspace`, stands for a Slack workspace that the organization has connected, either itself or through its Slack Enterprise Grid. The resource presents the workspace with the settings it stores or, with `include_inherited`, the settings that apply in it.

A configuration must supply two arguments. The first is `id`, a String holding the workspace's identifier, which starts with `slws_`. The second is `settings`, an attributes object holding the workspace's own settings. Terraform treats an omission as an instruction: any setting left out of `settings` is cleared, and the workspace then inherits it.

The provider's documentation illustrates the pattern with a workspace ID and a two-entry `settings` object that turns Claude on and gives it a short instruction:

```terraform
resource "anthropic_beta_claude_tag_slack_workspace" "example_beta_claude_tag_slack_workspace" {
  id = "slws_01Hq8TzW5mKc2YbX7vNd4RfJ"
  settings = {
    enabled      = true
    instructions = "Keep replies short."
  }
}
```

Four further attributes are read-only: `created_at`, `slack`, `sources` and `updated_at`. The `created_at` value is the time the workspace was set up, by whichever route, and it stays the same for as long as `id` does. Slack's own identifier for the workspace is held in `slack`, separately from the `slws_` identifier. For each setting, `sources` names the settings level that its value in `settings` comes from. The last, `updated_at`, is the time Claude Tag's record of the workspace last changed.